In its associative-array form, `agent:` tells `$client->beta->sessions->create()` which Claude Managed Agents agent a new session uses. The array in the PHP SDK (1.0.0+) has three keys. `'type'` is the string `'agent'`, while `'id'` and `'version'` take `$agent->id` and `$agent->version`, values returned when the agent was created. `$environment` below is an environment created earlier.

```php
$session = $client->beta->sessions->create(
    agent: ['type' => 'agent', 'id' => $agent->id, 'version' => $agent->version],
    environmentID: $environment->id,
    asyncTools: ['type' => 'enabled'],
    title: 'Quickstart session',
);
```